After two rounds of reviews that missed the point, an immunologist wants to plan how he presents his next project and to check that it suits him. Page 2 of the Impact Assessment Document, the deliverable of the Optimization Function Selection skill in Anthropic's bio-research plugin, covers three areas for this. Value system alignment records what drives him (discovery, enabling, problem-solving or building), his definition of success, whose approval matters and why, and how the project fits those values. Potential mismatches to avoid lists cases where others may judge the work by the wrong metric, each with a scenario and a prevention. The communication strategy gives an opening frame and key phrases for talks, abstract structure and an impact statement for papers, explicit scoring with justification for grants, and an alignment question for mentors.